**Scheduling on-call routines in plain language**

A prompt such as "run CI handoff every Monday at 9:00am EST," typed in the on-call Slack channel, is how Anthropic's CI team schedules a routine, its term for a regular action Claude takes. The same setup keeps memory across the channel, accepts turn-by-turn instructions while an incident is under way, and responds to channel events as they happen. The product behind these functions is Claude Tag, which CI engineer Sachin Malhotra called the backbone of the team's on-call agent in August 2026.